**Q: I keep seeing long lists of multi-agent architectures. My understanding is that Anthropic thinks only a handful really matter in production. Is that right?**

That's right. In its March 5, 2026 article "Common workflow patterns for AI agents—and when to use them", Anthropic said it had worked with dozens of teams building AI agents and that, in production, three patterns cover the vast majority of use cases. They are sequential (tasks in a fixed order), parallel (independent tasks run across agents simultaneously), and evaluator-optimizer (outputs refined iteratively). The choice among them still matters: each solves different problems, and Anthropic warned that picking the wrong one costs latency, tokens, or reliability.